`operator-guide.md` is the operator guide that ships inside each release archive of self-hosted Claude Managed Agents, the option in which you host the Managed Agents service and sandboxes. The guide in an archive covers that archive's version. Have Claude read it, and Claude can then help you configure your server, run it, and write code that connects to it.